A Claude Platform team that wants a different encryption key, or no customer key at all, has to set up a new workspace configured that way and send its traffic there. The existing workspace stays bound to its key. A Claude Enterprise organization has no comparable option inside the organization. Both outcomes follow from one rule of customer-managed encryption keys (CMEK): a key in use can be neither exchanged for another nor dropped.